**Clearing out unused plugin dependencies in Claude Code**

Some Claude Code plugins arrive automatically as dependencies of other plugins, and they can stay installed after nothing requires them. To remove those leftovers while keeping every plugin that you chose to install, use the prune subcommand at a shell prompt. Only auto-installed dependencies with no remaining dependent plugin are eligible for removal. The two commands below do the same thing, since the second name is an alias for the first:

```bash
claude plugin prune
claude plugin autoremove
```